From Anthropic's side, a token sent by an Azure Functions app and one sent from Azure Kubernetes Service (AKS) share their key contents: an issuer specific to the Microsoft Entra tenant, plus a managed identity's object ID in `sub` and `oid`. What varies in Claude API Workload Identity Federation is the route by which the workload fetched that token. On Functions, App Service, Container Apps, VMs and VM Scale Sets, the route is a managed identity. On AKS, it is Entra Workload Identity.